`git push ref` is a line in the log of a self-hosted Claude Managed Agents server, and it includes an `outcome` value. Seeing `ok` there isn't proof that the commits arrived, because the same value can be shown for a push that the Git host rejected. To confirm a push, open the branch on the Git host, and regard the agent's work as saved only after you see it there.